**The removed `/gateway-api/bootstrap` address**

`/gateway-api/bootstrap` was a Claude for Government address that a device's `bootstrapUrl` could end in. Release 2026.11.10.1 removed it as a breaking change. A device whose `bootstrapUrl` still ends that way gets no settings, so it has to use the documented address. The two endings differ by one path segment:

```text
/gateway-api/bootstrap         removed in 2026.11.10.1
/gateway-api/user/bootstrap    ending of the documented address
```